# Briefing: rate limits in the Enterprise Search plugin

**Subject.** MCP sources, the tools that Anthropic's Enterprise Search plugin queries through MCP servers, may cap how many requests they accept. The plugin's `source-management` skill instructs Claude on detecting, handling and preventing these rate limits.

**Detection.** According to the skill, a limit typically shows up in one of three ways: an HTTP 429 response, an error message mentioning "rate limit", "too many requests" or "quota exceeded", or responses that are throttled or delayed.

**Handling.** Claude is told to respect the limit and not retry immediately. The search carries on with the other sources so that one limited tool does not block everything. The user is informed which source is limited and that a retry is possible in a few minutes. If a digest is rate limited in the middle of a scan, Claude is to note the time range covered before the limit hit.

**Prevention.** The skill lists four habits. Check whether a source is likely to hold relevant results before querying it. Use targeted queries over broad scans when possible. Batch digest requests where the API supports batching. Avoid immediately re-running a query that was just run.

**Reporting.** Rate limiting is one of three states tracked per source during a session, alongside available and not connected. The skill's sample status display includes these lines:

```
  ~~CRM:   ✗ Not connected
  ~~knowledge base:      ⚠ Rate limited (retry in 2 min)
```

Results are also to be accompanied by a statement of which sources were searched, which tells the user the scope of the answer.